The `.file(...)` setter on `FileUploadParams.builder()` takes a `java.nio.file.Path` pointing to the local file that the Anthropic Java SDK should upload through `client.beta().files().upload(...)`. Uploading is the first of two steps toward giving a Managed Agents session that file. The second step reads `file.id()` from the upload result and places it in a `BetaManagedAgentsFileResourceParams`, which describes a file resource, meaning an uploaded file attached to a session.

```java
var dataCsv = Path.of("data.csv");

var file = client.beta().files().upload(FileUploadParams.builder()
    .file(dataCsv)
    .build());

var fileResource = BetaManagedAgentsFileResourceParams.builder()
    .fileId(file.id())
    .build();
```